A platform registering an individual end-user of its product through `POST /v1/user_profiles` on the Claude API does not have to say so, because that case is the default. The created profile returns with the value `application` even when the request was silent on the point. A reseller registering a company must send `passthrough` explicitly to avoid that default. The field that carries either value in the beta Create User Profile endpoint is `access_type`.

```json
"access_type": "application"
```